**I assumed the slide types in the Pitch Agent's pitch-deck skill were mandatory layouts, so it would rework my firm's template to fit them. Correct?**

No. The Content Mapping Reference, the file in the Pitch Agent plugin's pitch-deck skill that explains how to map source data onto template sections, says of itself: "This guidance describes common patterns, not requirements." Its descriptions of slide types, such as competitive landscape, financial summary and transaction comparables slides, list the content areas and data that such slides typically have. They are not a layout to be imposed on your deck. The reference, published in Anthropic's financial-services repository, states the aim directly: "The goal is to populate the template as designed, not to redesign it."